**We're about to hand provisioning to our identity provider. Which of my Admin API calls will stop working?**

In a Claude Enterprise organization with single sign-on, it depends on what the identity provider takes over. Three writes can start returning 400:

- **Invite creation** returns 400 if the identity provider provisions users automatically, through JIT or SCIM.
- **Role updates** return 400 if it manages roles, through advanced SSO or advanced SCIM provisioning.
- **Member removals** return 400 if it manages membership, through SCIM provisioning.

For example, under SCIM provisioning both your invite script and your `DELETE /v1/organizations/users/{user_id}` offboarding call fail with 400. Reads keep working in every single sign-on mode, and so does signing a member out everywhere (in beta).